**Several images, one zoom tool, hand-written loop. How do I read the arguments and pick the right image?**

In the Claude Cookbook's manual Python zoom loop for the Messages API, a tool call's arguments arrive as a dict in `block.input`. The loop pops the optional `image_index` (default 0, the first image) and range-checks it. An invalid index produces a text error result. Otherwise the remaining arguments go to `handle_zoom`, the crop-and-magnify function, which works on the original image.

```python
inputs = dict(cast(Mapping[str, Any], block.input))
image_index = inputs.pop("image_index", 0)
if not 0 <= image_index < len(originals):
    result = [{"type": "text", "text": f"Error: image_index {image_index} is out of range"}]
else:
    result = handle_zoom(originals[image_index], views[image_index].size, **inputs)
```

`originals` are the full-resolution images, and `views` are the pre-resized copies that Claude saw. The Cookbook also catches `TypeError` around `handle_zoom` to handle malformed calls.